FINRA/SEC filing triggers, capital requirements and regulatory approval conditions are the columns suggested when an acquisition target is a regulated financial business. For real estate the suggestions are estoppel requirements, subordination, CAM provisions, rent escalation and renewal options. A government contractor calls for FAR/DFARS citations, security clearance, flow-down clauses and novation consent requirements. These deal-type additions to the standard buy-side column set come from Anthropic's claude-for-legal repository, where the tabular-review skill keeps them in `references/ma-diligence-columns.md`.